Halfway through wiring up monitoring for a ski-resort concierge bot, an engineer knows that trace headers should travel with each request to Claude, but cannot remember which classes to combine or which package exports them.

For OpenTelemetry tracing with the Anthropic TypeScript SDK, the setup registers a propagator, the component the SDK uses to send the `traceparent` and `baggage` headers. One `CompositePropagator` holds two others in its `propagators` array: a `W3CTraceContextPropagator` and a `W3CBaggagePropagator`. All three classes live in `@opentelemetry/core`. The `propagation` object that registers them is imported from `@opentelemetry/api`.

```typescript
import { propagation } from "@opentelemetry/api";
import {
  CompositePropagator,
  W3CBaggagePropagator,
  W3CTraceContextPropagator,
} from "@opentelemetry/core";

propagation.setGlobalPropagator(
  new CompositePropagator({
    propagators: [new W3CTraceContextPropagator(), new W3CBaggagePropagator()],
  }),
);
```

The step cannot be left to `TracerProvider` from `@opentelemetry/sdk-trace`, because that class does not register a propagator.